**"Cheap" Versus "Cheapest Sonnet": Adjectives in Claude Model Requests**

Two phrases that sound alike can select different Claude models. On the Claude API, the word "cheap" by itself points to Claude Haiku 5.5, `claude-haiku-5-5`. The phrase "cheapest sonnet" points to Claude Sonnet 5.6, `claude-sonnet-5-6`. In the first case the adjective chooses the family. In the second the family is already named, and any attribute wording attached to it leads to the same Sonnet ID, whether the word is "cheapest", "newest" or "latest".

Other standalone descriptions follow the first pattern. "Fast" joins "cheap" at `claude-haiku-5-5`, and "balanced" goes to `claude-sonnet-5-6`. "Most powerful" and "most capable model" go to `claude-fable-5-2`, Claude Fable 5.2, which is also what "fable" and "fable 5.2" mean.

A family name with nothing attached has a default as well. "Opus" is Claude Opus 5.6 (`claude-opus-5-6`), "sonnet" is Claude Sonnet 5.6, and "haiku" is Claude Haiku 5.5. Saying "opus 5.6", "sonnet 5.6" or "haiku 5.5" changes nothing, and neither does "newest haiku" or "latest haiku".

A version number that differs from the default does change the result. The Sonnet 5 line holds three separate IDs: "sonnet 5" is `claude-sonnet-5`, "sonnet 5.5" is `claude-sonnet-5-5`, and "sonnet 5.6" is `claude-sonnet-5-6`. Likewise, a developer who says "haiku 4.5" is asking for the earlier model `claude-haiku-4-5`, which no adjective or bare family name selects.